Whenever a coordinator's note to the agent is refused, a food bank's volunteer scheduler simply resends it three times. The developer wants to replace that loop with handling for each cause.

In a Claude Managed Agents session with async tools (beta, header `managed-agents-2026-04-01`), the API can turn down a `user.message` event for reasons that include these four:

- **400, mixed request:** it also holds `user.interrupt` or `user.define_outcome` while the session is at `requires_action`. Send the interrupt alone, and answer the calls before defining an outcome.
- **400, budget reached:** raise or remove the budget.
- **403 or 400, credential:** Anthropic issued it to the agent's environment or limited it to one session. Send from your application.
- **400, inference geography:** the workspace doesn't allow the session's geography. Allow it again.

The list isn't exhaustive, so keep a fallback branch.